Users of Leo's chat-style code assistant often send a follow-up while a search is still running. Afterward, the results panel shows a short list as though it were the whole answer, and people trust it.

The TypeScript Agent SDK flags this case. Both `GlobOutput`, returned by the `Glob` tool that finds files by pattern, and `GrepOutput`, returned by the `Grep` search tool, have an optional `stoppedByMessage` boolean. It is `true` when a message sent to Claude stopped the search, which means the results may be incomplete. The field requires Claude Code v2.1.354 or later; since the SDK version tracks the bundled Claude Code version, Leo needs the SDK release with the same patch number or later.

```typescript
function searchNotice(output: { stoppedByMessage?: boolean }) {
  return output.stoppedByMessage === true
    ? "A message stopped this search; results may be incomplete."
    : "";
}
```